Claude Managed Agents exposes five endpoints for agents, the persisted and versioned objects that hold a model, system prompt, tools, MCP servers and skills. `POST /v1/agents` creates an agent, and `GET /v1/agents` lists agents. `GET /v1/agents/{id}` returns one agent, while `POST /v1/agents/{id}` updates it. The fifth, `POST /v1/agents/{id}/archive`, archives the agent. All three write operations use `POST`, and both read operations use `GET`.